**Q: I counted 14 tools on the Amass Connector. Did I get that right, and what are the ones that aren't search?**

Fourteen is right. Six are search tools, one per Core (the Amass Connector's name for its datasets), and eight do something else. Six of those eight retrieve a record, again one per Core:

```
get_amass_biomedcore_record
get_amass_drugcore_record
get_amass_genecore_record
get_amass_patentcore_record
get_amass_regulatorycore_record
get_amass_trialcore_record
```

The remaining two are `get_amass_regulatorycore_document_section` and `send_feedback`. RegulatoryCore, the dataset of FDA and EMA approvals, is the only Core with a second `get` tool; Amass says its approvals are backed by 466K+ parsed document sections. `send_feedback` is the only tool in the Claude marketplace listing whose name doesn't mention a Core.